A team that already runs an OpenTelemetry-compatible backend can have telemetry from Claude Code sessions sent there, and a team that prefers Dash0 as the destination can send it to Dash0. Both options come from one listing in the Claude plugin marketplace: the Dash0 plugin, which captures session activity as OpenTelemetry traces and works with any backend compatible with OpenTelemetry.